Writing help-center copy for a fan-fiction feedback app, a developer types, "Our AI provider never keeps anything you send, under any circumstances." The app calls the Claude API under an agreement in which prompts and replies are not stored after the response.

The sentence overstates that agreement. Legacy zero data retention (Legacy ZDR) means Anthropic does not store customer prompts or responses at rest after the API response is returned, except where needed to comply with law or combat misuse. Flagged content and legal holds are not covered by Legacy ZDR. They come under retention that applies regardless of arrangement, and HIPAA readiness excludes them as well. An accurate version of the copy says that prompts and responses are not stored at rest for eligible features, and names flagged content and legal holds as exceptions.